The `/chronology` skill in the litigation-legal plugin of Anthropic's claude-for-legal GitHub repository includes a de-duplication step, Step 4 of its workflow. After dated events have been extracted from a matter's documents, this step tells Claude to find the same event appearing in more than one document and merge those appearances into a single entry. The merged entry cites every document it came from. The skill's own illustration is a meeting that sits on three calendars and also produces a summary email, which it counts as "one event with four sources", not four events.